A solo developer is building a homework-planning app and cannot guess whether it will have fifty users or fifty thousand by the end of term. He wants to use Anthropic's models through his cloud provider, and he would like to begin this week without sizing machines for traffic he cannot predict.

Claude on Google Cloud, the offering that runs Anthropic's Claude models on Google Cloud, uses serverless infrastructure that scales with the workload. Anthropic says that this lets teams get started immediately and that the infrastructure provides exceptional performance. Its Claude on Google Cloud page sums this up under the heading "Simple to deploy, made to scale." Both of the developer's concerns are covered by Anthropic's claim: the immediate start answers his timeline, and scaling with the workload answers his uncertainty about user numbers.